Claude Sonnet 3.7, Claude Opus 4 and Claude Sonnet 4 were Anthropic model launches from the first half of 2025 that featured extended thinking. Claude Sonnet 3.7 came first, on February 24, 2025. It could produce near-instant responses or show its extended thinking step by step, both from one model. Claude Opus 4 and Claude Sonnet 4 launched on May 22, 2025, with extended thinking capabilities as well.